Marisol has used the Claude Code CLI for months and has settings in her home folder and in her data pipeline repository. Now she is moving a chore into a Python script and wonders whether she has to copy all that configuration into code.

She does not. In the Python Agent SDK, when the `setting_sources` option of `ClaudeAgentOptions` is left unset, `query()` loads user, project, and local settings, the same as the Claude Code CLI. Those are `~/.claude/settings.json`, `.claude/settings.json`, and `.claude/settings.local.json`.

```python
import asyncio
from claude_agent_sdk import query


async def main():
    async for message in query(prompt="Analyze this code"):
        print(message)


asyncio.run(main())
```

There is one exception to keep in mind: if she sets the `skills` option, the default for `setting_sources` differs. Listing the sources explicitly spares her from depending on either default.